`claims` is the only variable visible to the `condition` expression of a Workload Identity Federation rule on Claude Platform. It is a map containing the full decoded claim set of the incoming JWT, and nested objects appear as nested maps. The expression is written in Common Expression Language (CEL) and must evaluate to `true` for the matcher to pass:

```text
claims.sub.startsWith("repo:acme-corp/") && claims.ref in ["refs/heads/main", "refs/heads/release"]
```

Here `claims.sub` and `claims.ref` read two claims from that map. An expression that is true for unintended inputs grants unintended access.